Noor, a machine learning engineer, asks Claude to investigate a flaky test, and Claude spawns a subagent, a separate agent working under the conversation. She looks for **Run in background** under it so she can keep chatting, but the action isn't there.

In the Claude Code VS Code extension, this is the usual case: by default in VS Code, most subagents don't show **Run in background**. To learn why for this one, Noor opens the agent map and checks which agent the subagent branches from.

If it branches from the main agent and lacks the action, the subagent started in the background. Claude isn't waiting for it, so she can keep working as she is. The action shows when Claude starts waiting for a subagent it spawned from the main conversation.